`List without project_ids[]` opens the second sentence of a Claude Compliance API 400 `invalid_request_error` when a request to `GET /v1/compliance/apps/sessions/remote` (cloud-run sessions) names a single project that holds more than 5,000 sessions. When several projects together exceed 5,000, the message reads:

```text
The projects in project_ids[] have too many sessions to list by project. Send fewer projects, or list without project_ids[]: each session names its project in claude_project_id.
```

A total of 5,000 or fewer is within the filter's limit.